**I need a test checklist for a Claude API agent that uses both tools and thinking. What's specific to that combination?**

Cover four things when thinking, Claude's reasoning before it answers, runs in a tool loop:

1. **Blocks to send back:** which blocks from a response your code returns to the API.
2. **Changes during a turn:** what happens when something is changed while a turn is in progress.
3. **Tool choice:** how it works together with thinking.
4. **Placement:** where the thinking appears.

Add a truncation test as well. `max_tokens` caps thinking and text together, each request of the loop has its own limit, and one that's too low cuts off the answer.